**Fresh login, yet the ant CLI seems to ignore it**

*I just finished `ant auth login`, but the results from my Claude API commands don't look like they come from the account I signed in with. This shell has a lot of old exports in it. Could those matter, and how would I tell?*

They could. An environment variable is able to override the `ant` CLI's login, so a successful sign-in doesn't prove that the login is the credential in use. To find out, run:

```bash
ant auth status
```

If an environment variable is overriding your login, the command warns you about it. It also shows the organization and workspace you are logged in to, which you can compare with what you expected.